**Q: Managed Agents event list: how do I pair a built-in tool's result with its call?**

Match on `tool_use_id`. An `agent.tool_result` event represents the result of an agent tool execution, and its `tool_use_id` field holds the `id` of the `agent.tool_use` event that the result corresponds to. To fetch both kinds from the beta List Events endpoint of the Claude API, filter on the two types:

```
GET /v1/sessions/{session_id}/events?types[]=agent.tool_use&types[]=agent.tool_result
```

Index the `agent.tool_use` events by `id`, then look up each result's `tool_use_id` in that index. The result's own `id` identifies the result event itself, not the call. MCP tools use a different field name: `agent.mcp_tool_result` points to its call through `mcp_tool_use_id`.